A pharmacy-supply distributor adds a second Claude workspace for an inventory Q&A bot. Linking the company's bucket to it returns a 400 with `error.details.error_code` set to `grant_required`, and the developer suspects the bucket.

The cause is approval. Anthropic approves customer-owned storage (External Storage in the Admin API, part of the Enterprise Frontier Safeguards beta) for either a whole organization or chosen workspaces. On the attach request, `grant_required` means the approval doesn't cover this workspace, and nothing has changed.

First he checks that an Organization Admin has accepted the EFS and Enterprise Data Controls terms. Then he asks his Anthropic account team to have the workspace approved and resends the request. A fresh approval can take a short while to reach the API, so an immediate attempt may still return `grant_required`. He sends it again and contacts the account team if it continues.